`structuredContent`, the structured result of a Model Context Protocol (MCP) tool call, needs a wider type in SDKs according to the implementation guidance of SEP-2106, a proposal created on 2026-01-06 and now Final: it has to accept any valid JSON value. SDKs also need to update their JSON Schema definitions to match the loosened types for `inputSchema` (a tool's argument schema), `outputSchema` (its result schema) and `structuredContent`. In TypeScript, widening the field from `{ [key: string]: unknown }` to `unknown` is source-breaking for typed consumers, and maintainers should document the migration in SDK release notes.